**Q: My Claude-based data assistant handles lookups all day, then occasionally gets a thorny analysis request in the same thread. Bigger model for that turn, or something else?**

Keep the model and raise effort for that turn. Effort sets how many tokens Claude spends, and its per-message form lets you vary it between user turns while keeping the cached prefix, the part of the conversation that prompt caching already holds. A model switch starts the cache over and, for many pairs of models, drops the earlier model's thinking too. Per-message effort has restrictions and rules about when a change takes effect, so read its current documentation before building on it. Higher effort also costs money, and what it adds per task counts against your cost limit.